To learn what analysts expect of a company, and how closely they agree, the LSEG Financial Analytics Plugin's `/research-equity` command extracts four things: the median/mean estimate, how many analysts contributed, the range between the high and low estimates, and dispersion. These come from annual estimates (period type "A") for FY1 and FY2, covering earnings per share (EPS), Revenue, EBITDA and dividends per share (DPS). The tool that supplies them, called with the company's ticker in the second workflow step, is `qa_ibes_consensus`.